A prompt evaluation framework, as Claude Academy's course Claude with Google Cloud's Vertex AI describes it, is the setup that lets you measure improvement in a prompt systematically. It has three parts. Dataset generation creates test cases that represent real-world scenarios. Automated scoring uses consistent criteria to evaluate outputs. Performance tracking monitors improvements across iterations of the prompt.